At a pension plan's private equity program, an analyst receives valuation packages from the firms that manage its funds. These firms are the general partners, or GPs. She wants one tool that takes in those packages, puts them through a valuation template, and gets reporting ready for the limited partners, or LPs, who invest in the funds.

Valuation Reviewer, a plugin listed in the Claude marketplace on claude.com, covers that sequence. Its listing describes it in one line: "Ingests GP packages, runs valuation template, stages LP reporting." Those three steps match her workflow, from intake through the template to staged reports. To get it, she opens the plugin's page at claude.com/marketplace/plugins/valuation-reviewer and selects the "Add to Claude" link, which opens in a new tab.